`mcp-proxy` is the component of the Claude Enterprise MCP tunnel stack that the proxy settings configure. Those settings are `routes`, the nested `upstream` keys (`upstream.allowed_ips`, `upstream.tls.ca_file` and `upstream.tls.include_system_cas`), and `log_level`, where a dot marks a nested key. They don't configure a forward proxy. `routes` is the only required field. The configuration is strict: `mcp-proxy` doesn't start when it holds a key that the proxy doesn't recognize.